A manufacturing company's head of IT is assigning duties. One person will decide the outer limit of what each agent may reach, and another will run the server. She asks what each should hold.

The openshell-policy design in anthropics/claude-quickstarts, for Claude Managed Agents sessions in NVIDIA OpenShell sandboxes, separates the two roles. A ceiling is a signed file stating the most network access a profile, meaning one kind of agent, may ever have. The policy owner holds the ceiling signing key, which can change what a profile may ever hold. That key never reaches any machine that runs agents.

The operator and the OpenShell gateway hold the Docker socket. It grants everything on the host, and it never reaches a sandbox. The threat model trusts the operator with everything on the sandbox host short of widening a ceiling.